Searching the Java SDK for the setting name used in a colleague's TypeScript service turns up nothing for a hardware store chain's developer, who is building a shelf-label writer on ECS. Both services reach the Claude API through Workload Identity Federation (WIF), which exchanges a token from AWS Security Token Service (STS) for an Anthropic access token. The option that supplies the identity token has its own name in every Anthropic SDK:

| SDK | Option |
|---|---|
| Java | `IdentityTokenConfig` |
| TypeScript | `identityTokenProvider` |
| C# | `IdentityTokenProvider` |
| PHP | `identityProvider` |
| Python | `identity_token_provider` |
| Go | `option.WithFederationTokenProvider()` |
| Rust | `.identity_token()` |

The token comes from `GetWebIdentityToken` with `https://api.anthropic.com` as the audience. In SDKs where the option takes a token provider, each refresh makes a fresh STS call.